**Planning upkeep for two tunnels with different certificate issuers**

Picture two Claude Enterprise MCP tunnels. The setup component issues the server certificate for the first, so upkeep there means checking that renewal runs. Your team issued the certificate for the second, and that one needs a person or process of yours watching the calendar, because no job will renew it. Let it lapse and the second tunnel's requests fail. The manual tasks of adding a certificate authority, checking a certificate and renewing it belong to this second arrangement, called your own certificates.